**`RunUntilDoneAsync()` with `TryPickText` in C#**

`RunUntilDoneAsync()` belongs to the beta tool runner in Anthropic's C# SDK, the helper that executes tools for Claude. Awaiting it yields the final message, and `TryPickText` picks out that message's text blocks. The runner is built from a `MessageCreateParams` object plus a second argument listing tools that you defined earlier.

```csharp
var client = new AnthropicClient();
var runner = client.Beta.Messages.ToolRunner(
    new MessageCreateParams
    {
        Model = Model.ClaudeOpus5_6,
        MaxTokens = 1024,
        Messages = [new BetaUserMessageParam { Content = "What's 15 + 27?" }],
    },
    [getWeatherTool, calculateSumTool]
);

var finalMessage = await runner.RunUntilDoneAsync();
foreach (var block in finalMessage.Content)
{
    if (block.TryPickText(out var textBlock))
    {
        Console.WriteLine(textBlock.Text);
    }
}
```